`client.beta.sessions` is the Python SDK's sessions resource for Claude Managed Agents on Amazon Bedrock (beta), and `client.beta.agents` is its agents resource. Four other SDKs spell them differently:

- C#: `client.Beta.Sessions`, `client.Beta.Agents`
- Go: `client.Beta.Bedrock.Sessions`, `client.Beta.Bedrock.Agents`
- Java: `client.beta().bedrock().sessions()`, `client.beta().bedrock().agents()`
- PHP: `$client->beta->sessions`, `$client->beta->agents`

Other Claude Managed Agents guides may show different names. On Amazon Bedrock, the names listed here are the ones to use.